**After a pause and resume, the final Claude response stopped with `tool_use`. I handle only that response's tool calls, through an Anthropic SDK. Am I missing something?**

Possibly. Resumable Messages (beta, header `resumption-2026-10-08`, on models such as `claude-opus-5-6`) spreads one turn over several responses, and it sets special-case rules for tools and for the SDK.

For tools: at a `tool_use` stop with no `available` token, add that response's `content` to the turn's `assistant` message. Then apply the client tool rules, since earlier responses in the turn can contain tool calls as well. Never run tool calls from a response that stopped with `refusal` or `schema_enforcement_failed`.

For the SDK: its streaming helpers move an unfinished block from `content` to `incomplete_content`, a field that a raw stream leaves unfilled. Those items are informational, so don't send them back in `messages`.